An agricultural cooperative's developer, Ingrid, wrote a loop that walks through whatever Claude's web search hands back. It works most days, then breaks when the thing it receives is not a list.

The Claude Messages API types that content as `WebSearchToolResultBlockContent`, which takes one of two forms: an array of `WebSearchResultBlock` entries (the individual search results) or a single `WebSearchToolResultErrorObject`. Ingrid's loop met the error object, so she should check which form she has before iterating.

The input side follows the same pattern with different names. `WebSearchToolResultBlockParamContent` is either an array of `WebSearchResultBlockParam` or a `WebSearchToolRequestErrorObject`. Note the error type: the result content uses `WebSearchToolResultErrorObject`, while the input content uses `WebSearchToolRequestErrorObject`.